**Reviewing a pull request that adds `strict: true` to every tool. What does it actually fix?**

*We use tool use on the Claude API, and I want to know what we're buying.*

Strict mode addresses three symptoms in Claude's tool calls. The first is wrong parameter types, whose likely cause is an ambiguous schema. The second is parameters that your schema never declared, which comes from model over-generation when strict mode is off. The third is values outside an enum, where missing strict mode is one likely cause and an oversized enum is the other.

Check each tool before approving a blanket change: `strict: true` can be added only when that tool's schema falls within strict mode's supported subset. For wrong types and out-of-enum values, `input_examples` is an alternative fix.